A Model Context Protocol (MCP) client sometimes needs to know which transports a server offers, which protocol versions it speaks and how to connect to it before any connection exists. The proposal SEP-2127, created 2026-01-21, met this need with a standardized, self-contained document of structured metadata that clients can discover automatically ahead of connecting. This document is called an MCP Server Card.